**Q: We plan to ship community skills inside our own product. I expect legal-builder-hub will put GPL on the allowed list since it's open source?**

It won't. For the Product-embedding deployment context, the `cold-start-interview` skill in `legal-builder-hub` (anthropics/claude-for-legal) seeds `licenses:` in `allowlist.yaml` with the same list as Personal use: `MIT`, `Apache-2.0`, `BSD-2-Clause`, `BSD-3-Clause`, `ISC` and `CC0-1.0`. It also writes this comment at the top of the file:

```yaml
## License review required before shipping — anything not on this list needs legal sign-off.
```

Strong copyleft licenses (GPL, AGPL) are deliberately excluded. The skill's reason is that they create obligations that need legal review before you ship. Adding them requires a deliberate edit.